Tomasz copied the project folder of his team's scheduling extension to start a second, separate extension for inventory lookups in Claude Desktop. He is ready to hand the new file to his company's Owner for upload.

One check comes first. A custom desktop extension is uploaded as an MCP Bundle (MCPB, a .mcpb file), and the `name` field in its manifest.json must not overlap with any existing MCPB. Each distinct MCPB or desktop extension needs a unique name. Since Tomasz copied the folder, his manifest still carries the scheduling extension's name, and he has to give it a new one. An Owner or Primary Owner on a Team or Enterprise plan can then upload it with "Add custom extension" under Organization settings > Connectors > Desktop.